**Claude for M365 storage types**

Claude for M365 keeps its data in two kinds of browser storage: IndexedDB databases and local storage. All of it sits inside the operating system profile of the signed-in user on the device. Among the stores are `claude-chat-history`, which holds conversation transcripts, and `claude-local-skills`, which holds skills the user uploaded.